**Q: I typed `@` and the name of a file that I know exists, and Claude Code can't find it. Its Search tool comes back empty too. Is my repo broken?**

Probably not. Claude Code ships with its own copy of `ripgrep`, a file search program, and that bundled binary may not run on your system. When the Search tool or `@file` mentions aren't finding files, the bundled `ripgrep` is the first thing to suspect.

You can work around it by installing the `ripgrep` package for your platform and setting the environment variable `USE_BUILTIN_RIPGREP` to `0`, which tells Claude Code to use your installed copy. Afterward, run `claude doctor` in your terminal and look at the Search line to see which binary is in use.